**How to delete messages, files, emojis and reminders in Zoom Team Chat**

Removing something through the Zoom Team Chat API means matching the object to its path and identifier. These steps draw on team-chat.md, the endpoint inventory of the Zoom plugin in anthropics/knowledge-work-plugins. Prefix each path with `https://api.zoom.us/v2`.

1. **A message.** Inspect it with GET `/chat/users/{userId}/messages/{messageId}` (`getChatMessage`). When a correction is enough, PUT on that path updates it (`editMessage`). Otherwise DELETE removes it (`deleteChatMessage`).
2. **A scheduled message.** List them with GET `/chat/messages/schedule` (`listScheduledMessages`), then call DELETE `/chat/messages/schedule/{draftId}` (`deleteScheduleMessage`).
3. **A chat file.** Check it with GET `/chat/files/{fileId}` (`getFileInfo`) and remove it with DELETE on the same path (`deleteChatFile`). The tag's other two operations are POSTs: `/chat/users/{userId}/files` uploads a file (`uploadAChatFile`) and `/chat/users/{userId}/messages/files` sends one (`sendChatFile`).
4. **A custom emoji.** GET `/chat/emoji` lists them (`listCustomEmojis`), and DELETE `/chat/emoji/{fileId}` removes one (`DeleteCustomEmoji`). Emojis are added with POST `/chat/emoji/files` (`addACustomEmoji`).
5. **A reminder.** GET `/chat/reminder` lists reminders (`listReminders`). DELETE `/chat/messages/{messageId}/reminder` removes a message's reminder (`deleteReminderForMessage`), on the path where POST creates one (`createReminderForMessage`).
6. **A bookmark.** Here removal uses PATCH. `addOrRemoveABookmark` on `/chat/messages/bookmarks` both adds and removes, and GET on that path lists bookmarks (`fetchBookmarks`).